Where the store ID goes depends on the method in the Python SDK for Claude Managed Agents memory stores (public beta). Listing memory versions, the immutable snapshots of changes, puts it in first position. Fetching a version, redacting a version or deleting a memory gives first position to the `memver_...` or `mem_...` ID and moves the store to the `memory_store_id=` keyword.

```python
stores = client.beta.memory_stores

stores.memory_versions.list(store.id)
stores.memory_versions.retrieve(version_id, memory_store_id=store.id)
stores.memory_versions.redact(version_id, memory_store_id=store.id)
stores.memories.delete(mem.id, memory_store_id=store.id)
```